**Google shows an "Access blocked" page at sign-in**

A new analyst at a design agency clicks **Sign in with Google Cloud** in Claude Desktop, and the browser lands on a Google page that says "Access blocked." The agency runs Claude Desktop on 3P with Claude Models on Google Cloud (Anthropic managed), the Anthropic-operated Claude API billed through Google Cloud. It uses in-app Google sign-in, which needs Claude Desktop 19.28495.1 or later and signs users in through an OAuth client.

The agency's IT lead has three things to verify:

1. The OAuth client ID in the configuration is right.
2. The OAuth client's user type includes this particular user.
3. The Google administrator has allowed the OAuth client.

The third item is in the Google administrator's hands, so the IT lead asks that person to confirm it.